**Q: I'm new to the Anthropic Sandbox Runtime and want to call it from TypeScript instead of the CLI. What are the steps? I assume I must call a cleanup function myself at the end.**

A: Cleanup is optional: it happens automatically on process exit, though you can call `SandboxManager.reset()` when done. Import `SandboxManager` and the `SandboxRuntimeConfig` type from `@anthropic-ai/sandbox-runtime`, initialize (which starts the proxy servers), wrap the command, then spawn the result through a shell:

```typescript
import {
  SandboxManager,
  type SandboxRuntimeConfig,
} from '@anthropic-ai/sandbox-runtime'
import { spawn } from 'child_process'

const config: SandboxRuntimeConfig = {
  network: {
    allowedDomains: ['example.com', 'api.github.com'],
    deniedDomains: [],
  },
  filesystem: {
    denyRead: ['~/.ssh'],
    allowWrite: ['.', '/tmp'],
    denyWrite: ['.env'],
  },
}

await SandboxManager.initialize(config)
const sandboxedCommand = await SandboxManager.wrapWithSandbox(
  'curl https://example.com',
)
const child = spawn(sandboxedCommand, { shell: true, stdio: 'inherit' })

child.on('exit', async code => {
  await SandboxManager.reset() // optional
})
```